**Q: My understanding is that Claude Code's WebSocket watches can never reach internal addresses. Does that hold on our network, where traffic goes through a proxy?**

Not fully. For Monitor tool WebSocket watches, Claude Code denies URLs that point at a private, link-local, or cloud-metadata address, and that includes hostnames your own machine resolves to such an address.

A proxy is the exception. Claude Code doesn't check the address that the proxy finds, so behind a proxy a watch can reach a private, link-local, or cloud-metadata address unless the proxy blocks it. If those addresses should stay unreachable, block them at the proxy.